**Q: To keep my history tidy, I strip out the thinking blocks and save only the tool call before sending results back to Claude Sonnet 5.5. That's fine, right?**

It isn't. In a Claude API tool-use loop with extended thinking, the whole assistant turn goes back into the history. With the Anthropic Python SDK, where `full_conversation` is your message list:

```python
full_conversation.append({"role": "assistant", "content": response.content})
```

Keep the `thinking`, `text` and `tool_use` blocks in their original order and pass them back exactly as received. On Claude Sonnet 5.5, thinking blocks carry a signature and are bound to the conversation so far, so earlier assistant content has to be unchanged on each follow-up request. The same rule covers `redacted_thinking` blocks. Appending `response.content` directly handles all of this without filtering or rebuilding anything.